`claude-opus-4-8`, `claude-opus-4-7` and `claude-opus-4-6` are the aliases of the Claude Opus 4-series models among the current recommended Claude models. They correspond to Claude Opus 4.8, Claude Opus 4.7 and Claude Opus 4.6. All three are Active, with a 1M-token context window and 128K max output tokens. The Models API, shown here in the Python SDK, returns these limits live.

```python
m = client.models.retrieve("claude-opus-4-8")
m.max_input_tokens  # context window
m.max_tokens        # max output tokens
```